What if a model has no row in Anthropic's pricing table of tool use system prompt sizes, the tokens that the Claude API adds automatically to requests with `tools`? An estimate of the request's input is still available, whether or not the model is listed there, and it takes the tools into account. The feature to use for this is token counting on Claude Platform.